**Mid-prompt slash commands in Claude Code**

Slash commands typed in the middle of a prompt got better matching in Claude Code 2.1.265, released on September 8, 2026. The matches began appearing in a list, replacing the single suggestion shown before. Outside fullscreen mode, pressing Tab opens that list. The same improvement made a plugin skill findable by its bare name.